**Allowing a single outside read in Claude Code**

A user in Claude Code's auto permission mode may want to approve one read of a file that sits outside the working directories and still be asked about later ones. Auto mode shows a prompt before such a read, and the release of September 28, 2026, version 2.1.284, gave that prompt an answer for exactly this case, labeled "Yes, but ask again next time".